On a Windows laptop, a data analyst launches Claude Code the morning after a configuration push, and it closes straight away. The administrator had copied the same file to every machine.

That file came from the HIPAA settings example in the anthropics/claude-code repository. The Claude Code sandbox can't run on native Windows or WSL1, and the file's `sandbox.failIfUnavailable` setting makes Claude Code exit at startup there.

The README says to decide where each copy goes on Windows before editing, and it describes two copies. For terminal use, run the terminal in WSL2 and put the full file inside the distribution. For the Code tab of Claude Desktop and for Cowork, deploy a copy with the `sandbox` block removed to this path:

```
C:\Program Files\ClaudeCode\managed-settings.json
```

The analyst then moves her terminal work into WSL2, where bubblewrap and socat must also be installed.